After two days of rereading his own code, the developer of a screenwriting feedback tool can't find a bug, yet every flagged message that he requests returns 404. The cause may be something that code can't change.

Message reads, the Safety Cases API requests that read a flagged message, depend on two conditions to raise with Anthropic. Anthropic may not have turned on message reads for the organization. The organization may also no longer have Anthropic's approval to turn off Anthropic Human Review.

Some checks come first. On Claude Platform, he must send an access token for flagged messages, because a Developer API key returns this same 404. He should also check his requests against the limits on message reads and try again later. If every read still fails, he contacts his Anthropic account team and asks about those two possible causes.